Declan administers IT at an engineering firm that runs every application's sign-in through one central system. Staff have started using a dozen Model Context Protocol (MCP) servers, and each one asks every employee for separate approval. People complain about the repeated prompts, and the approvals happen outside the system Declan manages.

This is a recognized gap in the core MCP authorization pattern. Enterprises often have a centralized identity provider (IdP) that enforces policy across all applications, and making employees authorize MCP servers one by one both adds friction and bypasses the security controls already in place. The official extensions in the modelcontextprotocol/ext-auth repository address it. Declan's case calls for Enterprise-Managed Authorization, under which employees access MCP servers through the organization's IdP. He needs MCP clients that explicitly support the extension, because it is never on by default.